**Q: Is FutureHouse's Owl the same tool that used to be called "Has Anyone"?**

Yes, Owl was previously called "Has Anyone." It is FutureHouse's novelty-assessment agent, one of four Claude-powered agents from the research automation nonprofit, and it determines whether a research idea has precedent. The purpose is to help researchers avoid duplicating existing work while identifying innovative approaches. Skarlinski of FutureHouse explained how it searches: "Owl emphasizes recall, searching across fields to determine if your hypothesis is truly novel." Recall in this sense means finding as much of the relevant prior work as possible.